**Reading a browser tool call**

A call to a browser tool in the beta Messages API of the Claude platform is a block with `type: "tool_use"` and `toolset_name: "browser"`. It also has an `input`, an optional `caller`, and an `id` restricted to letters, digits, underscores and hyphens:

```
^[a-zA-Z0-9_-]+$
```

The `name` field tells which tool is involved. A block with `name: "double_click"` is a `BetaBrowserDoubleClickToolUseBlock`, while `name: "close_tab"` marks a `BetaBrowserCloseTabToolUseBlock`.